Claude Fable 5.1 was asked to review a clinical research project for Rakuten Medical after three other frontier models had already signed off on it, according to a testimonial on Anthropic's Claude Platform page. The model found a gap that none of the three had seen and insisted on testing it further. It then put forward a completely new hypothesis, which, the customer said, turned a dataset it had written off into a new research direction in one afternoon.